A few renders of an interior-design moodboard assistant take many times longer than the rest. One engineer wants a timeout, another wants to retry, and a third wants to cap the calls that the Claude API agent can make.

Nobody can pick well yet, because the lever that fits the slowest Claude tasks (the p99 tail) depends on why they are slow. The family of options is limits, retries and hedges, and the diagnosis comes first.

The team looks at its slowest recorded tasks and asks what happened in them. If the agent kept looping, a limit on calls fits: a cap on calls per task plus a last-call message. If replies ran long, a limit on tokens fits. If calls stalled, showing Claude a count will not hold by itself, and an enforced stop such as a task timeout is needed. The chosen change is then checked on the eval.